**I heard batch jobs can generate up to 300k tokens. Can I turn that on for Claude Opus 4.5?**

Claude Opus 4.5 isn't among the models listed for it, and its max output is 64K tokens. The 300k output limit is a beta feature of the Message Batches API, enabled with this beta header:

```
output-300k-2026-03-24
```

The models that support it are Claude Opus 5.5, Claude Opus 5, Claude Opus 4.8, Claude Opus 4.7, Claude Opus 4.6, Claude Sonnet 5.5, Claude Sonnet 5, Claude Sonnet 4.6 and Claude Haiku 5.5. The higher ceiling applies to batches, while the synchronous Messages API has its own limit, for example 128K tokens on Claude Haiku 5.5.